**The `mention_group` endpoints of the Zoom Team Chat API**

`/chat/channels/{channelId}/mention_group` is the Zoom Team Chat API path for a channel's mention groups: GET lists them and POST creates one. Appending `{mentionGroupId}` addresses a single group, which PATCH updates and DELETE deletes. The Zoom plugin's Team Chat reference in anthropics/knowledge-work-plugins lists these with the operation IDs shown on the right:

```
GET    /chat/channels/{channelId}/mention_group                    getChannelMentionGroup
POST   /chat/channels/{channelId}/mention_group                    createChannelMentionGroup
PATCH  /chat/channels/{channelId}/mention_group/{mentionGroupId}   updateChannelMentionGroup
DELETE /chat/channels/{channelId}/mention_group/{mentionGroupId}   deleteAChannelMentionGroup
```